# Code review: a result handler for the TypeScript Agent SDK

**Submitted code**, inside a `for await` loop over `query()`:

```typescript
if (message.type === "result") {
  if (message.subtype === "success") {
    console.log("ok", message.result);
    console.log("all tokens", message.usage);
  } else {
    console.log("failed", message.result);
  }
}
```

**Comment 1: `"ok"` is printed too early.** An `SDKResultMessage` with `subtype: "success"` can have `is_error: true`, which happens when the turn ended in an error such as a failed API request. Test `is_error` before reporting that the turn worked.

**Comment 2: log the HTTP status.** When an API error terminated the conversation, `api_error_status` on the success arm holds its HTTP status code. Without an API error it is absent or `null`, so the code must tolerate both.

**Comment 3: `result` doesn't exist in the `else` branch.** The `result` string, like the optional `structured_output` and `deferred_tool_use`, is on the success arm only. The error arm supplies `errors`, an array of strings, and optionally `startup_failure_reason`.

**Comment 4: `usage` isn't all tokens.** It covers the main agent loop and leaves out subagent and auxiliary model calls, and in streaming-input sessions it is per-turn. Use `modelUsage`, which gives per-model totals for every model call made through the query pipeline during this `query()` call: the main loop, subagents, and internal calls such as compaction and Workflow agents. It still omits some helper calls outside that pipeline, such as token-counting requests.

**Revised code:**

```typescript
if (message.type === "result") {
  console.log("per-model totals", message.modelUsage);
  if (message.subtype !== "success") {
    console.log("failed", message.errors, message.startup_failure_reason);
  } else if (message.is_error) {
    console.log("turn error", message.api_error_status ?? "no API status");
  } else {
    console.log("ok", message.result);
  }
}
```